Last month's export showed twelve service accounts in the analytics workspace, and today's shows eleven. Ravi, a data engineer who maintains the export, knows that a colleague archived an old ingestion service account in between, but he assumed it would still appear with some kind of marker.

The export uses the Claude API's beta List Service Account Workspace Members endpoint, `GET /v1/organizations/workspaces/{workspace_id}/service_accounts`. This endpoint omits memberships of archived service accounts from its results, so the archived ingestion account no longer shows up at all.

Ravi adjusts his comparison notes: an entry that disappears between two exports may reflect an archived service account. He also records that the list never includes the implicit default-workspace membership. The export authenticates with an OAuth access token scoped `org:admin`, because Admin API keys are not accepted.